**Q: Checking my reading of hookify's block-dangerous-rm example: the pattern expects exactly one space between rm and -rf, so two spaces would slip past it. Correct?**

No, two spaces still match. The example rule `block-dangerous-rm` in the hookify plugin (anthropics/claude-plugins-official) uses these settings:

```yaml
event: bash
pattern: rm\s+-rf
action: block
```

The pattern is a regular expression. In it, `\s` stands for a whitespace character and `+` means one or more of them, so `rm\s+-rf` matches `rm`, then any run of at least one whitespace character, then `-rf`. A command with one space matches, and so does a command with two or more. The rule applies this pattern to `bash` events, and when the pattern matches, the action it takes is `block`.